A size-limited database column or header is the wrong place for the value that lets a Claude API client pick up a stopped turn. The value grows along with the block that was left incomplete, so its size varies from one stop to another. It also uses up part of the request size limit when it is sent back. This variable-size value is the resumption token of Resumable Messages, a beta feature.